**Briefing: the Bitmovin plugin for Claude**

*Purpose.* Bitmovin has a plugin in the Claude plugin marketplace on claude.com. Its listing describes its aim as teaching Claude how to integrate the Bitmovin Web Player SDK, in both v8 and Player Web X. The topics it names are installation, DRM (digital rights management), ads, analytics, subtitles, React/Next.js/Vue patterns, and common pitfalls.

*Developer tier.* The plugin is marked Verified. In the Claude marketplace, Verified plugins come from developers whose identity Anthropic has verified.

*Contents.* Six skills are listed as included:

1. `bitmovin`
2. `bitmovin-encoding-live`
3. `bitmovin-encoding-vod`
4. `bitmovin-observability-ad-report`
5. `bitmovin-observability-collector-integration`
6. `bitmovin-observability-root-cause-analysis`

The names fall into three groups. One skill carries the plain product name, two share the `bitmovin-encoding-` prefix, and three share the `bitmovin-observability-` prefix.

*The hub.* The first skill, `bitmovin`, is described as the "Hub skill for Bitmovin video infrastructure." It is meant for conversations in which the user mentions Bitmovin, and also for questions on video playback, encoding, transcoding, streaming, player integration or video analytics. A mention of the company is one trigger, and a question about any of those video topics is another.